**Q: My team runs Claude Code through Amazon Bedrock. Can we still pick up local sessions from our phones with Remote Control?**

Not in that setup. Remote Control, which connects claude.ai/code or the Claude app for iOS and Android to a Claude Code session on your machine, is unavailable when you use Amazon Bedrock. The same is true for Google Cloud's Agent Platform and for Microsoft Foundry, so moving to either of those wouldn't help. Signing in through an enterprise Claude apps gateway also rules it out. The feature requires a claude.ai login, done with `/login`, on a Pro, Max, Ultra, Team or Enterprise plan.